**Curious why a Claude tool example in Java imports Jackson. Is that only for serialization, or do those annotations matter?**

They matter, because they supply the text Claude sees about the tool. The Anthropic Java SDK's beta tool runner generates a tool definition from an input class, and it reads two annotations from `com.fasterxml.jackson.annotation`:

```java
import com.fasterxml.jackson.annotation.JsonClassDescription;
import com.fasterxml.jackson.annotation.JsonPropertyDescription;

@JsonClassDescription("Add two numbers together")
static class CalculateSum {
    @JsonPropertyDescription("First number")
    public double a;

    @JsonPropertyDescription("Second number")
    public double b;
}
```

`@JsonClassDescription` goes on the class and becomes the tool's `description`, here "Add two numbers together". `@JsonPropertyDescription` goes on each public field and becomes that property's `description` inside `input_schema`, so `a` is generated as `{ "description": "First number", "type": "number" }`.